Each time Aisha, a QA tester, retries a failing local tool in Claude Desktop, she closes and reopens a log file in her editor to see what changed. One terminal command can show Claude Desktop's Model Context Protocol (MCP) logs, which record server connections and each server's stderr output, and keep them updating.

On macOS, this lists recent entries and follows new ones:

```bash
tail -n 20 -f ~/Library/Logs/Claude/mcp*.log
```

Linux uses a different folder with the same behavior:

```bash
tail -n 20 -f ~/.config/Claude/logs/mcp*.log
```

Windows is the exception. This PowerShell command displays recent logs only and does not follow new entries:

```powershell
type "$env:AppData\Claude\logs\mcp*.log"
```

Aisha leaves the macOS command running while she repeats her test. On the team's Windows PC, she runs the PowerShell command again after each attempt.